Sunita has just joined a marketing agency and received an invitation to its Claude Team plan with the User role. She drafts a message asking her manager for more privileges, assuming she needs them before she can start conversations or keep her client work together in one place.

No role change is needed. On Claude Team and Enterprise plans, all four built-in roles (User, Admin, Owner and Primary Owner) can create and modify chats and use projects. Sunita can begin both right away as a User.

The new version of projects, which is in beta, is also available to all four roles, but only when it is turned on. If her agency hasn't turned it on, Sunita should ask an Owner or the Primary Owner, the only roles with that permission.